Setup version 3 of the Anthropic Sandbox Runtime (srt) Windows install locks out older releases on the same machine. Once `windows-install` has been re-run at that version, an older srt release refuses to start its sandbox, instead of running commands under a token that the kept write grants on project directories were not made for. The older release's message also says to re-run the install, but doing so with that older release is a downgrade, which has its own cleanup procedure to follow first.